ZDR, short for zero data retention, is not something Claude Managed Agents (beta) is eligible for, with a single exception: self-hosted Managed Agents under Legacy ZDR. A session, which is started with an agent and an environment, is a stateful resource. Its transcript stays in place until you delete it. An agent running in a cloud environment falls outside the exception, so its sessions are not ZDR-eligible.